**How `handle_zoom()` crops from the original**

`handle_zoom()` in the Claude Cookbook's Python zoom tool converts coordinates from the copy Claude viewed (width `view_w`) into positions on the full-resolution `original`. One factor, `scale = original.width / view_w`, covers both axes because the earlier resize preserved the aspect ratio. Each coordinate is multiplied and rounded, the box is cut out with `original.crop(box)`, and the crop is enlarged with LANCZOS resampling to `zoom_size()`, the largest aspect-preserving size within the model's image limits.

```python
scale = original.width / view_w
box = (round(x1 * scale), round(y1 * scale), round(x2 * scale), round(y2 * scale))
cropped = original.crop(box)
zoomed = cropped.resize(zoom_size(cropped.width, cropped.height), PILImage.Resampling.LANCZOS)
```